A release manager at an online retailer has spent years building the rules that govern what ships: required checks, sign-offs and deployment policies. She is open to letting agents move approved code toward customers, but she doesn't want to replace those rules to do it. Cosmos by Harness, the Claude-powered software factory platform in the Claude Marketplace, describes this stage as "Pull request to production". Its listing says that once a pull request has been reviewed, it is ready for Harness agents to do three things: test it, secure it and deploy it. Those agents operate under the policies, checks and approvals that the customer already has. For the release manager, the existing rules are therefore the ones that apply as a reviewed change goes to production.